**Q: Where do I mount a certificate so the self-hosted Claude Managed Agents server serves HTTPS on 8400? External services will be calling it on Kubernetes soon.**

TLS goes in front of the server. The server speaks plain HTTP on port 8400, and requests from your applications carry the server API key. Before any client outside the cluster connects, place a load balancer or ingress that terminates TLS in front of the `cma-server` Service.

Once it is up, test it from outside the cluster, with your hostname in place of `<host>`:

```bash
curl -s https://<host>/cma-server/healthz
```

A working setup responds with:

```json
{"status":"ok"}
```

The proxy has its own requirements too, including unchanged paths and headers, unbuffered responses and no caching.